To protect a written answer that it no longer displays, the Security posture page in claude.ai usually refuses to save when someone attests again to the same security control. Such an answer is a hidden comment: it was saved before data-handling settings stopped the organization from saving comments. Where the save is not refused, re-attesting has its ordinary effects, with the new fields taking the place of the old ones and the previous comment ending up kept, replaced, or deleted.